Connecting audio from a callback, and not during the join itself, is the pattern the Windows troubleshooting guide in Claude's Zoom plugin gives for Zoom Video SDK apps. The join context sets `context.audioOption.connect = false;`, and the connection happens once `onSessionJoin` fires:

```cpp
void onSessionJoin() override {
    sdk->getAudioHelper()->startAudio();
}
```

This pair of changes is the remedy for unconnected audio, which the guide identifies as the cause of the problem it titles "No audio after joining".